**Code review: `OpenTelemetry = false` in one file, `OpenTelemetry = new() { ... }` in another**

*Both lines set the same property on `AnthropicClient` in our C# codebase. A boolean and an object? One of them has to be a bug.*

Both are valid. The `OpenTelemetry` property holds the client-level tracing settings in the Anthropic C# SDK, and it accepts two forms. A settings object configures tracing, for example through `Traces.ContentMode`. The value `false` turns spans off for that one client.

```csharp
// Settings object: record content.
AnthropicClient client = new()
{
    OpenTelemetry = new() { Traces = new() { ContentMode = OpenTelemetryContentMode.Content } },
};

// false: no spans from this client.
AnthropicClient quietClient = new() { OpenTelemetry = false };
```

The setting belongs to the client that carries it, so `quietClient` being silent doesn't switch off spans for `client`. `OpenTelemetryContentMode` comes from the `Anthropic.Core` namespace.